Explicit approval from the user is the condition for starting to build the feature. Once it is given, the instructions have Claude reading every relevant file found in earlier phases, building according to the architecture that was chosen, keeping strictly to the codebase's conventions, producing clean code with good documentation and keeping the todo list current along the way. That gate and those steps define Implementation, Phase 5 of the Feature Development Plugin's `/feature-dev` command in the GitHub repository anthropics/claude-plugins-official.